Raising a developer's Claude Code spend cap on Google Cloud can be scripted, so a ticketing workflow can drive the change. Setting caps and altering them later can both be done programmatically, and information can travel the other way too, with spend-limit status sent directly into the ticketing system. The interface for all of this is the admin API for spend limits that the Claude apps gateway serves.